# How to list what a Managed Agents agent is allowed to do

The agent object returned by the Claude API's beta endpoint `POST /v1/agents` (header `anthropic-beta: managed-agents-2026-04-01`) shows which tools an agent has and whether it can delegate work. These steps use Python on the parsed JSON.

**Step 1: list the agent toolset.** The `tools` array mixes the agent toolset with MCP toolsets and custom tools, so filter on `agent_toolset_20260401`. Each item in its `configs` array covers one tool, such as `bash`, `edit`, `read` or `write`, and reports an `enabled` boolean and a `permission_policy`, which is always allow, always ask or auto.

```python
for tool in agent["tools"]:
    if tool["type"] == "agent_toolset_20260401":
        for cfg in tool["configs"]:
            print(cfg["name"], cfg["enabled"], cfg["permission_policy"])
```

**Step 2: check delegation.** For a `multiagent_20261001` configuration, `subagents` controls spawning session threads and `workflows` controls starting workflow runs. Once enabled, both expose the same two fields.

```python
ma = agent["multiagent"]
if ma and ma["type"] == "multiagent_20261001":
    for key in ("subagents", "workflows"):
        member = ma[key]
        if member["type"] == "enabled":
            print(key, "inline:", member["inline_agents"]["type"])
            for ref in member["predefined_agents"]:
                print(" ", ref["id"], ref["version"])
```

**Step 3: interpret the output.** Under `subagents`, `inline_agents` tells whether the agent can define unsaved agents as it spawns threads, and `predefined_agents` are the saved agents it can spawn. Under `workflows`, the same fields apply to a run's plan: whether it can define unsaved agents, and which saved agents it can use. Each saved agent is resolved to a specific version.